Looking for the tool that provides `renew-cert` in an MCP tunnel deployment on Claude Platform (research preview)? It is inside the `mcp-proxy` image, and it is the same binary that provisions the tunnel's credentials when you use programmatic access. Helm users know it as the setup Job (the pre-install hook), Compose users as the `setup` service (the profile), and it is also called the setup hook, setup binary or setup CLI. All of these mean the setup component, the `setup` binary.